An MCP server, a command hook, or a plugin monitor in a Claude Code session runs as its own process, unconstrained on the host, even when command sandboxing is in use. Read, Edit, WebFetch, and similar built-in tools are also left out, for another reason: they live inside the Claude Code process, do not launch arbitrary code, and answer to path or domain permission rules instead. Both gaps follow from the scope of the sandboxed Bash tool, which is a per-command sandbox and does not cover everything in a session.